A cabinetmaker's cut-list planner asks Claude Opus 4.5 (`claude-opus-4-5-20251101`) how to fit panels onto plywood sheets. Its developer turns on reasoning for the hard layouts, sees every call succeed, and finds no reasoning in any response. Each request still ends with an `assistant` message holding `Sheet 1:`.

That final `assistant` message is a prefill, text that Claude continues. On Claude 4.5 and earlier models, a request that has a prefill and also sets `thinking.type` to `enabled` isn't rejected. The Claude API treats extended thinking as off for that request, so the response contains no `thinking` block and no error flags the conflict.

To stop the prefill from switching thinking off, the developer drops it, ends `messages` with the `user` message, and describes the layout format in the system prompt. Claude Opus 4.5 is deprecated on Anthropic-operated platforms, and its recommended replacement doesn't accept a prefill.